**`URLElicitationRequiredError`, code `-32042` (MCP SEP-1036)**

`URLElicitationRequiredError` is a JSON-RPC error with code `-32042`. A Model Context Protocol server MAY return it when a request cannot be processed until a URL mode elicitation, an out-of-band interaction at an external URL, is completed. Its use is restricted: the server MUST NOT return it except when the user interaction requires URL mode elicitation. The error is defined in SEP-1036, a Final proposal created 2025-07-22 and preserved as a historical record of the accepted design rather than the authoritative current text.